**Recording tokens and sandbox usage from one object**

A monitoring script that already stores `input_tokens` and `output_tokens` for each Claude API response can capture code execution tool usage from the same `usage` object, one level deeper. In the sample below, the response used 105 input tokens and 239 output tokens and reported a code execution value of 1. The full path to that last value is `usage.server_tool_use.code_execution_requests`.

```json
{"usage": {"input_tokens": 105, "output_tokens": 239, "server_tool_use": {"code_execution_requests": 1}}}
```